A `url` plugin marketplace in Claude Desktop on 3P serves its `marketplace.json` catalog over HTTPS. To roll out an update, publish the new archive, then update the archive's `url` and `sha256` in `marketplace.json`. If the marketplace is pinned, also update `manifestSha256` and deploy the configuration. In Claude Desktop 19.39161.0 or later, users can't add plugins from the marketplace while their `manifestSha256` doesn't match the file.